In the upgrade checklist for a warranty-claim summarizer, one line says "keep reasoning depth as is." The team tuned that value carefully on the previous Claude model and sees no reason to touch it when the model name changes.

That line should be replaced. Default effort differs by Claude model, and the token allocation behind each level of `output_config.effort` can change between models, so `medium` on the new model may not spend what `medium` spent on the old one. After a migration on the Claude API, the team looks up the new model's own default effort and runs a fresh sweep from there: the same sample claims at each level the model accepts with their `thinking` setting, compared on cost and quality. The old level is not carried over.